Marisol runs sales operations and has watched two customers cancel after months of glowing dashboards. She wants a hands-on exercise showing how an AI agent can be prompted to read past good numbers, and she would rather not build test data herself.

The account-intelligence breakout in Anthropic's Agent SDK workshop (the anthropics/agent-sdk-workshop repository) covers this case. She starts it with one command:

```
./workshop breakout account-intelligence
```

The default task is account A-2201, Pelledryn Data Sciences, a sample customer whose usage metrics look healthy while its executive sponsor is leaving. Because the default task is that tricky account, her first run already tests whether the agent notices the hidden risk. With the starting prompt, the agent should flag the sponsor departure.